Picture an application on Claude Platform that submits work through the Batch API, uses the Skills API, and connects to tools. Whatever those APIs keep at rest is encrypted with the organization's key, and so is its MCP and tool configuration. At-rest data from context management (beta), advisor tool (beta), MCP connector (beta), computer use, browser use, structured outputs, text editor, bash, code execution, web fetch, and web search is too. The feature responsible is customer-managed encryption keys (CMEK).